**Experiment plan: an effort sweep for a spreadsheet assistant on Claude Opus 5.6**

*Background.* The assistant uses adaptive thinking on the Claude API, so Claude decides for each request whether to reason and at what length. Effort is the setting that shifts how often and how deeply it does so.

*Why run the experiment.* The default, where Claude thinks as much as the request and the model's default effort call for, stays unless our tests show too much or too little thinking. We are checking for three signs: long reasoning on simple requests, fast but shallow answers where care was needed, and conversations with only a few hard turns.

*Expected behavior at each level.*

- `low`: the least thinking possible, skipped where speed matters most.
- `medium`: moderate thinking, which can be skipped on routine questions.
- `high`: thinking on most requests that gain from it, and deep thinking on complex ones.
- `xhigh`: readier and deeper than `high`, designed for long exploration.
- `max`: the readiest and deepest, with `max_tokens` as the only bound on length.

*Known risk to test.* Users often ask for a bare figure, such as a column total after discounts. When only a number is requested at `low` or `medium`, Claude Opus 5.6 occasionally skips steps and gets the calculation wrong. Having the model work out its calculations prevents this, so the runs at those two levels include that instruction.

*Method.* Send the same requests at each level, and compare how often Claude thinks, output tokens, latency and answer quality.

*Decision rule.* If none of the three signs appears, we ship the default.